**What can a text block contain besides the text? I'm trying to mark a spot for caching and can't tell if that's only for text.**

In the beta Claude Messages API (`POST /v1/messages`), a text content block needs `type: "text"` and a `text` string of at least 1 character, so an empty string is not valid:

```json
{"type": "text", "text": "Hello, Claude"}
```

Two more fields are optional. One is `citations`, an array of citation objects. The other is `cache_control`, which creates a cache control breakpoint at that content block, and it is the field you want. It isn't limited to text: image blocks, document blocks and search result blocks each accept an optional `cache_control` as well.